**A libc suggestion in a TypeScript Agent SDK launch error**

A suggestion about libc at the end of a launch error in the TypeScript Claude Agent SDK names only one of the things that may have gone wrong. The error that carries it appears when the Claude Code binary is present but unable to run, and also when the `cwd` option points to a nonexistent directory. Check both possibilities before settling on libc. The full message begins `Claude Code native binary at <path> exists but failed to launch`.